**Workshop lab: give an agent two codebases and watch it push (Claude Managed Agents, Python)**

Participants can do this lab wherever the Managed Agents API offers GitHub access: the Claude API, Claude Platform on AWS, or Claude Models on Google Cloud (Anthropic managed). All three have it in beta, for all models that the feature supports. The lab assumes a Python SDK `client`, an `environment`, and an `agent` that declares the GitHub MCP server at `https://api.githubcopilot.com/mcp/` along with an `mcp_toolset` for it.

**Task 1.** Mount two repositories. A session accepts more than one, and each further `github_repository` entry in `resources` (`Resources` in C# and Go) adds a mount. The frontend lands in `/workspace/frontend` and the backend in `/workspace/backend`, with a token given per entry.

```python
resources = [
    {"type": "github_repository",
     "url": "https://github.com/org/frontend",
     "mount_path": "/workspace/frontend",
     "authorization_token": "ghp_your_github_token"},
    {"type": "github_repository",
     "url": "https://github.com/org/backend",
     "mount_path": "/workspace/backend",
     "authorization_token": "ghp_your_github_token"},
]
session = client.beta.sessions.create(
    agent=agent.id, environment_id=environment.id, resources=resources
)
```

With a `limited` environment, this call fails with a 400 error when the MCP server's host is missing from `allowed_hosts`. Setting `allow_mcp_servers` to `true` in the environment's networking turns that check off.

**Task 2.** Send the instruction as a `user.message` event with a text block.

```python
client.beta.sessions.events.send(
    session.id,
    events=[{"type": "user.message", "content": [{
        "type": "text",
        "text": "Fix the type error in src/utils.ts, commit it to a new branch, and push it.",
    }]}],
)
```

**Task 3.** Observe the work. Creating branches, committing changes and pushing them are things that the GitHub MCP server lets the agent do. Through the session event stream, participants can follow the agent and steer it while it opens a pull request.